Getting conversation content and activity events from Claude Enterprise into a security or compliance tool takes two steps. One step is connecting the tool. The other belongs to the organization's Primary Owner, who turns on the Claude Compliance API. Anthropic's Claude changelog says that once both are done, Claude can make that content and those events available to the connected tool.